Amara is on call for a travel booking assistant that sends only the newest message on each follow-up. Occasionally a follow-up fails, and her alert shows just an exception class. She needs to tell "this conversation can't be picked up" apart from an ordinary bad request.

The assistant uses message threads, the Claude API beta (`message-threads-2026-08-12`) that keeps a conversation on the server. A request with `"thread": {"type": "continue", ...}` can fail with one of three error codes: `thread_not_found`, `thread_already_continued`, or `thread_continue_in_flight`. All three mean that the thread can't be continued. The code sits in the error body at `error.details.error_code`. With the Python SDK, where `e` is the caught exception:

```python
details = e.body.get("error", {}).get("details") if isinstance(e.body, dict) else None
code = (details or {}).get("error_code")
```

Logging `code` lets Amara separate these failures from other errors.